**If I delete a Claude Enterprise member's personal spend override, doesn't that leave them free to spend without any cap?**

Not if they inherit a default. `DELETE /v1/organizations/spend_limits/{spend_limit_id}` in the Spend Limits API removes the per-user override, and the member then falls back to any seat-tier, group or organization default that applies to them. Identify the override by its spend limit ID, not the user ID. The `id` returned when you set it works. In the Python SDK:

```python
import anthropic

client = anthropic.Anthropic()

deleted = client.beta.organization.spend_limits.delete("spl_01RsTuVwXyZaBcDeFgHiJk")
print(deleted.id)
```

The call needs an Enterprise Admin API key with `write:spend_limits`, and it can't delete the inherited rows themselves. To see where the member landed, read their row from `GET /v1/organizations/spend_limits/effective`.